**Two Python clients, two credentials: host and sandbox compared in Claude Managed Agents**

A self-hosted, sandbox-per-session deployment of Claude Managed Agents (beta) written with the Python SDK contains two programs. Both construct `AsyncAnthropic`, but they construct it differently.

**The host program claims work.** It holds the environment key and starts one sandbox for each claimed item. `launch_container` stands for your own launcher.

```python
async with AsyncAnthropic(auth_token=environment_key) as client:
    async for work in client.beta.environments.work.poller(
        environment_id=environment_id,
        environment_key=environment_key,
        auto_stop=False,
    ):
        await launch_container(work)
```

The poller gets `auto_stop=False` since the launched sandbox is responsible for the stop call.

**The sandbox program runs one session.** Its client receives no credential.

```python
from anthropic.lib.environments import EnvironmentWorker

async with AsyncAnthropic() as client:
    worker = EnvironmentWorker(client, workdir="/workspace")
    task = asyncio.create_task(worker.handle_item())
    loop = asyncio.get_running_loop()
    for signum in (signal.SIGINT, signal.SIGTERM):
        loop.add_signal_handler(signum, task.cancel)
    with contextlib.suppress(asyncio.CancelledError):
        await task
```

Called without arguments, `handle_item()` takes its inputs from the `ANTHROPIC_*` variables that a spawn script would also forward. It authenticates with `ANTHROPIC_WORK_SECRET`, the secret Anthropic issues for that session.

**Why the credentials differ.** `ANTHROPIC_ENVIRONMENT_KEY` grants access to every session in the environment. Inside a sandbox, the agent's commands can read the worker's environment variables, so the key must not go there.

**Why the sandbox program handles signals.** When the container is stopped, `SIGINT` or `SIGTERM` triggers `task.cancel`. The cancellation gives the worker the chance to upload memory files that changed and to delete the memory store directories before exiting. Suppressing `asyncio.CancelledError` lets the `await` end without raising that exception.